# Briefing in questions and answers: `shopping-agent/core` in anthropics/commerce-agents

**What is this directory?**
It is the Python package `shopping_agent` in Anthropic's Claude Commerce Agents repository. The shopping agent, which a business embeds in its app for customers, runs on the Messages API, the Claude Agent SDK and Managed Agents, and this package holds everything that the three paths agree on.

**Does it contain the turn loops?**
No. They are next door, in `runtime-messages-api/` and `runtime-agent-sdk/`. The hosted path has a server, which is in `managed-agents/`.

**How many methods does `StorefrontBackend` have?**
A deployment implements `StorefrontBackend`, from `backend.py`. Eleven of its methods are required. It additionally has `get_account_context`, `get_disclosure` and `checkout_handoff`.

**Where are tool calls handled?**
They are handled by `ShoppingToolExecutor` in `executor.py`, which provides one handler for each tool over the shared frame. The class is subclassed and handed on under the name `executor_class`.

**Which models are the rules in `grounding.py` for?**
They are for the earlier models. The module covers three areas of grounding rules: policy, order and catalog.

**What do `fencing.py` and `memory.py` hold?**
Together they contain the fence named `storefront_data` and the extraction prompt.

**How is the package tested?**
One command runs its tests:

```bash
pytest shopping-agent/core/tests
```